A security engineer is evaluating a plugin and wants to know what data it would actually give Claude access to. He needs to understand whether a question about a single prompt can be tied back to the person and the machine involved.

The Origin plugin's listing in the Claude marketplace answers this by describing its data model. According to that listing, Origin Analytics connects Claude to an organization's live endpoint telemetry, meaning data reported from the organization's devices. The connection runs through what the listing calls a typed analytics graph. That graph spans five kinds of things: endpoints, identities, sessions, prompts, and files. For the engineer, the list covers the pieces he asked about, since prompts, identities and endpoints all appear among the five, alongside sessions and files. These are Origin's own claims about its product, as stated on its marketplace page.